**My Slack sidebar is a disaster, something like eighty channels. Can I just tell Claude to look at it and reorganize everything for me?**

Claude Tag (Claude working in your Slack workspace) can't see your sidebar. Slack doesn't expose personal account settings to apps, and that covers your sidebar, notification preferences, channel membership, and DMs between you and other people. There is still a way to get help: paste the list of channels or send a screenshot of it, and Claude can propose an organizing scheme. You then apply that scheme yourself in Slack.